New hires at a veterinary clinic chain get their Claude access when someone remembers to click through the admin screens. A developer wants a nightly script to take over this work, along with a cost report, and doesn't know where to begin.

Managing a Claude organization from code takes two steps, in a fixed order. The developer first gets an admin credential, which is an Admin API key or token. The script then calls whichever API fits the job:

- The Admin API manages membership and related objects.
- The Usage and Cost Analytics API reports token usage and cost.
- The Analytics APIs report Claude Code use or how people use Claude in Claude Enterprise.
- The Compliance API reads activity records.

For the clinic chain, that means obtaining the credential, then using the Admin API for new hires and the Usage and Cost Analytics API for the report.